Leaving `thinking` and `tool_choice` as they are is possible when Messages API code moves to Claude Opus 5.6 from `claude-opus-5-5` or `claude-sonnet-5-6`. The remaining work lies elsewhere. In either case, confirm that the model's data retention requirement is met. A Claude Opus 5.5 codebase needs a look at history handling, since earlier turns must stay unchanged when thinking blocks are sent back. A Claude Sonnet 5.6 codebase needs every Sonnet advisor or fallback swapped out; the advisor tool (beta) rejects Sonnet models.